Turning off dynamic filtering, the code-execution-based filtering of search results in the Claude API's `_20260209` and later web tools, is required to use those versions with Zero Data Retention (ZDR). It is done by permitting only direct calls from Claude, so that the internal code execution step never runs. Site publishers might still keep URL parameters when web fetch retrieves their content, whatever this setting says. The setting itself is `"allowed_callers": ["direct"]` on the tool definition:

```json
{
  "type": "web_search_20260209",
  "name": "web_search",
  "allowed_callers": ["direct"]
}
```